**Managed Agents session budgets: scope and units**

Session budgets are a Claude Managed Agents feature that sets a hard cap, in dollar terms, on one session. The budget's amount is written in cents, so "500" means $5. Anthropic groups session budgets with output caps among the tradeoff levers, the ones that exchange cost for intelligence, and not among the free wins that cut spend without touching quality. A workspace spend limit is a different control, which serves as the backstop for both kinds of lever.